**Does every eval input have to be committed as a file? I always assumed the test set lives in git next to the runner.**

It doesn't have to. When the production inputs for a Claude app eval contain PII (personally identifiable information) or fall under a retention policy, one option is to commit only their identifiers. The runner, which is the script that feeds each input through your app, takes an identifier and fetches the real input at eval time.

The repo then holds a list of IDs in place of transcript text, and nothing sensitive ever lands on disk. You still evaluate against real production inputs, the highest-fidelity source available for an eval.